For a workshop on tool integrations, instructor Lucía wants every GitHub lookup her demo agent makes to go through the connected GitHub server, never through a command line. Her Python agent uses the Claude Agent SDK with the GitHub MCP server, which supplies GitHub tools over the Model Context Protocol. Setting `allowed_tools=["mcp__github"]` alone does not achieve her goal, because that option affects permission prompts and not availability. The agent would still have Bash and could run the `gh` CLI instead of MCP.

The Claude Cookbook's observability agent notebook (September 12, 2025) closes that route by naming four tools in `disallowed_tools`:

```python
options = ClaudeAgentOptions(
    model="claude-opus-5-5",
    allowed_tools=["mcp__github"],
    disallowed_tools=["Bash", "Agent", "WebSearch", "WebFetch"],
)
```

Blocking Bash removes `gh`. The list also covers `WebSearch`, `WebFetch` and `Agent`, the subagent tool (called `Task` before claude-agent-sdk 0.2). Lucía adds her server config through `mcp_servers`.